Full provenance chains from input to output, with intermediate steps, are the Advanced tier of traceability in Anthropic's guide "Zero Trust for AI agents". A provenance chain records an agent's complete decision history, including retrieved context, tool outputs and reasoning steps. The implementation enables replay of agent decisions for audit and supports regulatory requirements for algorithmic explainability. It sits above request IDs at the Foundation tier and distributed tracing at the Enterprise tier.